Kenji works on concurrent code and has added a class to the Anthropic SDK for Python that holds a lock and a flag marking when work has finished. Its constructor arguments are already described at the top of the class, and repeating them feels wasteful to him.

Three docstring rules in the CLAUDE.md file of the anthropic-sdk-python repository apply. Docstrings use plain, complete sentences. An attribute whose use isn't obvious, with a lock and a completion flag as the guide's own examples, gets a short `"""` docstring under it saying what it is for. Constructor arguments are documented in the `__init__` docstring, even when that repeats the class docstring, so that IDEs show them.

So Kenji writes a brief docstring beneath the lock and another beneath the flag. He also describes each argument in `__init__`, accepting the repetition because it is what makes the descriptions appear in a user's editor.